**Half my team says "interceptor" and half says "middleware" when we discuss the Anthropic SDK. Are these separate features we need to choose between?**

There is no choice to make, since both words name one hook. The Anthropic SDK provides it so that you can intercept and modify the requests and responses the SDK handles. Your code gets control at two moments: before the HTTP client sends the request, and after the HTTP client receives the response.

The vocabulary shifts by language, which may explain the split on your team. The Python SDK registers the hook with `middleware=[first, second]`, while the Java SDK uses `.addInterceptor(first).addInterceptor(second)`. The hook runs on every attempt to send a request, and the SDK's automatic retries count as attempts.